# Questions from users about Claude Desktop v5.11492.0

These answers are for people whose organization runs a third-party (3P) deployment of Claude Desktop, meaning one with its own model provider. The release date was 2026-11-12.

**Can I make Claude ask before it uses the web?**
Yes. The update placed Web search and Web fetch under Connectors in the + menu and in Customize > Connectors. You can set either to Always ask or Blocked. You can't loosen what `builtinToolPolicy` or `disabledBuiltinTools` sets, and on Bedrock you will see only Web fetch.

**Why did my copied conversation continue without a prompt?**
The behavior of `claudeAiImport.automatic3pImport` changed. Most Cowork and Chat sessions that it copies from this version on continue at your first message and skip "Continue this conversation?". Code sessions still ask, as do sessions that earlier versions copied.

**Why are models that were grey now selectable in the Code tab?**
When `inferenceModels` is set, an `availableModels` list in any Claude Code settings file, managed or not, stopped greying out entries in the model menu. It still does so if Claude Code's managed settings name a policy helper.

**Why do I have to reconnect a connector?**
Some people with connectors on a Claude apps gateway needed to reconnect once after updating. This could affect a computer login that several people share, or one where a different sign-in method was used before the gateway.

**What is new on screen?**
Chat, Cowork and the Code tab gained Mermaid diagrams for `mermaid` code blocks, in both replies and Markdown file previews. In the Code tab, the Terminal, Browser and side chat panes gained a Minimize button, which the Browser pane shows only with `builtinBrowserEnabled` on.